Two result parsers are on the design sketch for an online-education company's developer portal: one for plugin checks run against a GitHub URL, one for checks run against an uploaded zip. A single parser is enough. In Claude Enterprise's Plugins API, `validate_repository` and `validate_archive` return an identical marketplace validation report, with `type` set to `"plugin_marketplace_validation_report"` and these fields:

* `valid`
* `ref` and `commit_sha`
* `total_plugin_count`
* `manifest_error` and `manifest_error_code`
* `plugin_errors` and `plugin_warnings`

The portal should look at the manifest pair first. `manifest_error` and `manifest_error_code` are set when nothing could be validated: the repository or archive was unreadable, or `marketplace.json` is missing, malformed or over a limit. Per-plugin findings appear separately, in `plugin_errors` for plugins that a synchronization would skip and in `plugin_warnings` for plugins with warnings.